`"resources": "dynamic"` marks a skill whose content is generated dynamically, such that stable digests cannot be published. In the MCP Skills Extension (SEP-2640, Final, created 2026-04-23), a server MUST set it in place of the file array in that case. The explicit marker lets a host tell a deliberately unverifiable skill from a malformed entry. Such a skill offers no content integrity and cannot be content-bound. Hosts MAY decline to load it, and server authors SHOULD expect that some will.

```json
"resources": "dynamic"
```